**Keeping per-task notes current with Claude Code**

To keep a written record of each task and project that stays up to date as pull requests go by, you can give Claude Code the upkeep. Claude refreshes the notes after each PR, and `CLAUDE.md` refers to the place where they live. One engineer on Anthropic's Claude Code team works this way, in an advanced setup known as a notes directory.